**Q: Where does Anthropic's capacity-plan skill show which upcoming projects are short-staffed?**

Look at two parts of the output template used by the capacity-plan skill in the Operations plugin of Anthropic's knowledge-work-plugins repository. The Upcoming Demand table lists each project with its start, its end, the resources it needs in FTEs (full-time equivalents), and whether it is covered or a gap:

```markdown
| Project/Initiative | Start | End | Resources Needed | Gap |
|---|---|---|---|---|
| [Project] | [Date] | [Date] | [X FTEs] | [Covered/Gap] |
```

Right after it, Bottlenecks names the skills or roles that are oversubscribed and the time periods with a crunch. The table flags shortfalls project by project, while Bottlenecks identifies them by skill, role and timing.